`BetaWorkspace` is the object that the Claude API sends back from its beta Create Workspace endpoint, `POST /v1/organizations/workspaces`. Its `type` field gives the object type, which for Workspaces is always `"workspace"`. The `id` string is the ID of the Workspace, and the `name` string is the Workspace's name. A further string, `display_color`, holds the hex color code that represents the Workspace in the Anthropic Console.